**Letting a model decide instead of a shell script**

Some checks in Claude Code are easier to state in words than to write as a shell script, such as judging whether an action should be allowed or blocked. For these, Claude Code can pass the event's input and a prompt you wrote to a Claude model, receive a structured JSON decision back, and act on it without further steps from you. No Bash command runs at any point in that flow. The hook that works this way is the prompt-based hook, selected by setting `type` to `"prompt"`.